On Track, At Risk, Delayed and Complete are the four labels available for showing where a deal milestone stands. The label sits in a row next to the date the milestone was targeted for, the date it actually happened, and any notes. This layout comes from the per-deal milestone table of deal-tracker, a skill in the investment-banking plugin of Anthropic's anthropics/financial-services GitHub repository.